**Running late result: shape and cost (Claude API)**

A running late result, also called a progress update, is a `tool_result` sent after an async tool call's first result while the work is still going. It repeats the call's `tool_use_id` and sets `"status": "running"`:

```json
{
  "type": "tool_result",
  "tool_use_id": "toolu_01",
  "content": "Job 12: 120 of 228 tests done so far. FAILED test_login",
  "status": "running"
}
```

Every such update takes one request and one response from Claude. For that reason, output that comes in between requests is collected and sent as a single block.